**Labeling who sent an incoming agent message**

Hannah runs a newsroom tool in which several agents pass drafts to one another on Claude Managed Agents. Her timeline prints "from: undefined" on some messages, and she suspects lost data.

Nothing is lost. The `agent.thread_message_received` event, returned by the Claude API's beta List Events endpoint (`GET /v1/sessions/{session_id}/events`), marks the arrival of an agent-to-agent message. It identifies the sender in two ways. `from_session_thread_id` is the public `sthr_` ID of the thread that sent the message. `from_agent_name` is optional and names the callable agent the message came from; it is absent when the primary agent was the sender.

Her JavaScript fix, applied to the parsed event:

```javascript
const sender = event.from_agent_name ?? "primary agent";
const thread = event.from_session_thread_id;
```